`approve` is not exported by the Anthropic Go SDK. It is developer-written code in the streaming pattern for Claude Managed Agents (beta), called when a tool call pauses for the client's decision. It receives the streamed union event and returns a `bool`, true to allow. Inside, it asks a person or applies the application's own rule, and it denies the call when running unattended.

```go
func approve(e anthropic.BetaManagedAgentsStreamSessionEventsUnion) bool {
    if unattended { // your own flag
        return false
    }
    return askOperator(e.ID) // your own prompt to a person
}
```